Proof of receipt for an answer to a Safety Case comes in the same HTTP exchange that submits it. When the beta Safety Cases API accepts the request, it replies with status 200 and returns the closed case, so an automated tool can inspect that object to know the answer reached Anthropic. The field to check is `status.reason.type`, which holds `responded`.